A mismatch between an AI system and the company's AI policy cannot simply be flagged and left open. Once a policy commitment is rated 🟡 or worse on the scale of 🟢, 🟡, 🟠 and 🔴, one of two things has to happen: the policy is updated before deployment, or the design changes. This rule governs Section 7, AI policy consistency, in the default AI impact assessment template of aia-generation, a skill that ships with the ai-governance-legal plugin in anthropics/claude-for-legal.